Five events in a Claude Managed Agents (beta) stream commonly appear together: a thread is created (`session.thread_created`), starts working (`session.thread_status_running`), a message with advice comes in (`agent.thread_message_received`), the thread idles with `stop_reason: end_turn` (`session.thread_status_idle`), and it ends (`session.thread_status_terminated`). The message may also land after the last two, so client code should not depend on its position. This pattern, on a thread named `anthropic.advisor`, is an advisor consultation, in which the primary thread consults a second model mid-turn.